Crawling any public website takes no connector in Anthropic's Small Business plugin, because the skill that does it, `seo-ai-visibility`, is web-native and treats Shopify and Wix as optional. Working with customer reviews is possible from pasted or exported reviews and the web when nothing is connected. For the connected path, a storefront (Shopify or Square), a payments connector (PayPal, Square, or Stripe) or a CRM is enough, and Zoho Desk and Gmail or Microsoft 365 can be added. That review skill is `review-reputation`.